Luis, an open-source contributor, has edited the Postgres transcript adapter in the Claude Agent SDK for Python repository and wants to check it on his laptop, where no database is installed.

The tests for `PostgresSessionStore`, the reference adapter, need a real Postgres server and skip unless `SESSION_STORE_POSTGRES_URL` is set. A Docker container supplies the server. Luis installs the optional `[examples]` dependency group, starts `postgres:16-alpine` on port 5432, and passes the URL to `pytest`:

```bash
pip install -e '.[dev,examples]'

docker run -d -p 5432:5432 -e POSTGRES_PASSWORD=postgres postgres:16-alpine

SESSION_STORE_POSTGRES_URL=postgresql://postgres:postgres@localhost:5432/postgres \
    pytest tests/test_example_postgres_session_store.py -v
```

The password in the URL matches the `POSTGRES_PASSWORD` value given to the container. With the variable set, the tests run against that server instead of skipping.